**New to this. If I hit Terminate on a row in the MCP Inspector's Active Sessions, what happens, especially if another browser tab is still using it?**

**Terminate** closes that session's connection, which also ends its stdio server process, and removes the row from the list. If another tab is still attached to the session, that tab is told the connection was terminated. Active Sessions in the MCP Inspector web client, the list of all connections the backend holds, has two other controls. The refresh button re-reads the list, and **New tab** opens another Inspector tab that has its own session.